An architecture firm's tool sends project material to Claude for review. Small projects go through, but the biggest submissions fail with a 413.

The Claude API returns 413 `request_too_large` when a request exceeds the maximum allowed number of bytes. The maximum depends on the endpoint. On the first-party Claude API the limits are:

| Endpoint type | Maximum request size |
| --- | --- |
| Messages API | 128 MB |
| Token Counting API | 128 MB |
| Batch API | 256 MB |
| Files API | 500 MB |

These figures apply to the first-party API only, so other platforms' limits need a separate check. On the first-party API, Cloudflare returns the 413 before the request reaches the API servers.

The developer should measure each request's size in bytes and keep it under the limit for the endpoint being called, which is 128 MB if the review tool uses the Messages API.